**Admin API organization resources and session thread agents in PHP**

A type for the agent of a session thread reached the Anthropic PHP SDK on 2026-08-26 under the name `SessionThreadAgentEntry`. PHP code also gained access that day to the organization resources of Anthropic's Admin API, which were added under `client.beta.organization`. A further addition was the beta called `thinking-display-updates`. The release containing all three was version 0.44.0 of `anthropics/anthropic-sdk-php`.